A doctoral student, Tunde, is about to mark up a long research paper with Claude and wants to know in advance how the session will run and where he gets a say.

The default workflow of `/pdf-viewer:annotate`, a command in the PDF Viewer plugin from Anthropic's anthropics/knowledge-work-plugins repository, is AI-driven and has seven steps:

1. **Open** the PDF in the viewer.
2. **Understand** it by reading the first page range.
3. **Propose** annotations to the user.
4. **Apply** them once the user approves.
5. **Review** a screenshot with the user and ask for edits.
6. **Iterate** by moving to the next section and repeating.
7. **Finish** with a reminder that the annotated PDF can be downloaded from the viewer toolbar.

Tunde therefore has two chances to steer each batch: he approves the plan before anything is applied, and he requests edits after seeing the screenshot.